**Knowing that a run has sent its final event**

A client of the Claude Managed Agents beta can stop waiting for a workflow run's events once one particular event arrives, because no other `workflow_run.*` event for that run follows it. The same event carries the outcome of the run, the background execution of an agent-written multi-agent program, in its `result` field. The value might be `{"type": "stopped"}`, `{"type": "completed"}`, or an error. This closing event is `workflow_run.status_ended`.